Owen, an analyst at a regional credit union, just had Claude build a new campaign dashboard. His reviews from earlier years each use a different layout, so comparing them means hunting for the same number in three different places. He had planned to rebuild them cell by cell.

Claude can do the restructuring as a follow-up in the same conversation. Owen attaches the older reports and writes:

```
I'm attaching performance reviews from years prior. Reformat these older
reports to match the new structure. Keep all the original data and insights,
just reorganize into the current template format.
```

Claude preserves the data and insights in each old report while rearranging everything to match the new format, so his past and current dashboards end up consistent with one another.